Client Ready, `msg_type: 7`, is the message that starts Zoom RTMS streaming in the partner-built Zoom plugin's RTMS lifecycle guide (anthropics/knowledge-work-plugins). It carries the `rtms_stream_id` and goes out on the signaling WebSocket, not the media WebSocket. The client sends it only after the media socket delivers a successful media handshake response, meaning `msg_type: 4` with `status_code === 0`.

```javascript
mediaWs.on('message', (data) => {
  const msg = JSON.parse(data);
  
  if (msg.msg_type === 4 && msg.status_code === 0) {
    // Media handshake success - tell signaling we're ready
    signalingWs.send(JSON.stringify({
      msg_type: 7,                  // Client ready
      rtms_stream_id: streamId
    }));
  }
});
```